**Can I switch which model Claude replies with in Slack? Ideally one default for the company and a different one for our engineering channel.**

Yes, Claude Tag supports both. To change the default everywhere, use **Model** at the top of the Claude Tag admin page, `claude.ai/admin-settings/claude-tag`.

For one place, open the **Channels** tab under **Claude's access**, select the workspace or channel, and use **Model** on its page. A model set on a workspace or channel replaces the one it would otherwise inherit, so your engineering channel can differ from the company default. To confirm which model answered, look at the footer at the end of Claude's reply in the Slack thread, which names the model.